**Is listing eligibility lists a regular GA call now, or do I still send a beta header? Which headers go on the request?**

List Eligibility Lists (`GET /v1/user_profiles/eligibility_lists`) is a beta endpoint of the Claude API. The example request for it sends this beta header and API version:

```bash
-H 'anthropic-version: 2026-10-21' \
-H 'anthropic-beta: platform-efs-attestation-2026-11-05'
```

The endpoint also accepts `anthropic-workspace-id`, an optional string header. On `api.anthropic.com`, the example authenticates with `Authorization: Bearer $ANTHROPIC_API_KEY`. Sending the right headers doesn't grant access by itself, because Anthropic has to approve a platform before it can call this endpoint.